**Comparing two methods on the same points**

*Q: I've already placed my points on Claude's interactive scatter. To compare against a robust fit, do I need to start a new chart and recreate them?*

No. On Claude.ai you can ask Claude to overlay a second thing on the canvas you already built. Both stay visible, and dragging a point shows how differently they respond. For your case, a prompt like this does it:

```
Overlay a robust regression on the same points I made. I want to drag the outlier and watch both lines move.
```

You then have the original fitted line and the robust regression on one plot, reacting to the same outlier as you move it.